**Is there a hook for the end of a Claude Code session?**

*I know about SessionStart. I thought there was no matching hook for when a session finishes. And if there is one, can it show a message?*

A matching hook exists. Claude Code 1.0.85, released August 19, 2025, introduced the SessionEnd hook, a few weeks after SessionStart arrived in 1.0.62 (July 28, 2025). Messages came in a later step: Claude Code 1.0.112 (September 12, 2025) added `systemMessage` support for SessionEnd hooks. `systemMessage` is the field in a hook's JSON output for displaying warnings and context. So SessionEnd itself dates from 1.0.85, while using `systemMessage` with it dates from 1.0.112.